# Security Briefing: Where Sensitive Data Appears with the Anthropic Terraform Provider

The documentation for the Anthropic Terraform provider identifies several places where sensitive content can be exposed. They are Terraform state, plan output, and the machine that runs Terraform.

**Configuration in plain text.** State and plan output both contain the configuration unencrypted. For this provider, that includes system prompts, tool schemas, memory content, and inline skill files. Both state and plans need to be protected as sensitive data, and the provider's docs point to HashiCorp's "Manage sensitive data" page for how to do so.

**Secrets.** An argument whose name ends in `_wo` is write-only, which means that its value is never stored in state. Vault credential secrets are passed this way. The guarantee has a limit. A saved plan still contains a secret that is written in the configuration or passed through an ordinary variable. The remedy is to pass secrets through variables declared with `ephemeral = true`.

**MCP server URLs.** State records the MCP server URLs of every agent that Terraform reads, and this extends to the agents that `anthropic_beta_agents` lists. A token placed in such a URL would therefore sit in state. Tokens belong in a vault credential instead of the URL.

**Credentials on the machine.** Provisioners, `external` data sources, and other providers can read the Anthropic credentials that are in the environment and in `~/.config/anthropic`. The docs' instruction is to run only configurations and modules that you trust.